Check who else in your company relies on a cloud account before you link it in Anthropic's Verification Portal. Use by a second Anthropic organization of yours, for example the one behind Claude Models on Google Cloud (Anthropic managed) or Claude Platform on AWS, means talking to your account team first. One account type needs that same first contact, together with its associated standard account: AWS GovCloud (US).